Ravi's build machines have a small system drive, so he wants Claude Code's temporary files somewhere else. He put `TMPDIR` in the repository's `.claude/settings.json`, and Claude Code dropped it.

In Claude Code, the `env` block of project and local settings can't set variables that choose where Claude Code stores or writes its own files: `CLAUDE_CONFIG_DIR`, `CLAUDE_CODE_TMPDIR`, and operating-system directory variables such as `HOME`, `TMPDIR`, `TMP`, `TEMP`, and the `XDG_*` family. Ravi sets the variable in his shell, user settings (`~/.claude/settings.json`), or managed settings instead.

His Windows colleagues face a related rule. Those two files can't set the variables that pick programs and machine-wide configuration for processes Claude Code starts, such as `SystemRoot`, `ComSpec`, `ProgramData`, `LOCALAPPDATA`, `PATHEXT`, `PSModulePath`, and the `ProgramFiles` family. Running `claude --debug` shows a warning for a dropped variable.